**We rely on fast mode with Opus 5.5 on the Claude API. Do Fable 5.2 and Mythos 5.2 have it, and what does it cost?**

Both do. Claude Fable 5.2 accepts `speed: "fast"` in Messages API requests on the Claude API, just as Claude Opus 5.5 does. The rate is $16 USD per million input tokens and $80 USD per million output tokens, compared with $8 USD and $40 USD for Claude Opus 5.5 in fast mode.

Claude Mythos 5.2 supports fast mode in Messages API requests too, and on the Claude API its price matches fast mode for Claude Fable 5.2. Re-baseline your costs against these fast mode prices after moving.